**Q: I'm reviewing a draft against the 3-statement-model skill in anthropics/financial-services. Which P&L and balance sheet rows does it name as bold?**

The skill's formatting reference names eight rows on each of those tabs.

On the Income Statement (P&L) tab, they are Gross Revenue, Total Cost of Revenue, Gross Profit, Total SG&A (selling, general and administrative expenses), EBITDA (earnings before interest, taxes, depreciation and amortization), EBIT (earnings before interest and taxes), EBT (earnings before taxes) and Net Profit After Tax.

On the Balance Sheet tab, they are Total Current Assets, Total Non-Current Assets, Total Other Assets, Total Assets, Total Current Liabilities, Total Non-Current Liabilities, Total Equity, and Total Liabilities and Equity.

The list is non-exhaustive, so any other total, subtotal or summary calculation row is bold too.